**Setting one baseline for all built-in agent tools**

Built-in tools such as bash, read and web_search are on by default once a Claude Managed Agents agent includes the built-in toolset. To switch the whole set off and re-enable selected tools, or to give every tool the same starting rule for auto-approval versus confirmation, there is no need to repeat settings per tool. Put `enabled` and `permission_policy` in the `default_config` of `agent_toolset_20260401`, then use `configs` for per-tool overrides. The Create Agent call is beta (`anthropic-beta: managed-agents-2026-04-01`).

```json
{
  "type": "agent_toolset_20260401",
  "default_config": {"enabled": false},
  "configs": [{"name": "read", "enabled": true}]
}
```